An astronomy outreach group's developer maintains a deployment script that loops over model names and assumes each can be created on Azure hosting and called with an API key. Someone has just appended the Claude Mythos models to the loop.

They need separate handling in Microsoft Foundry. Claude Mythos 5.2 (`claude-mythos-5-2`), Mythos 5.1 (`claude-mythos-5-1`), and Mythos 5 (`claude-mythos-5`) have limited availability, so the script should not count on access. All three are hosted on Anthropic only, with no Azure hosting. For Mythos models, authenticate with Microsoft Entra ID tokens, sent as `Authorization: Bearer {TOKEN}`.

Claude Mythos Preview is a different case again: it is a research preview that invited customers can use on Foundry. Without an invitation, it does not belong in the loop.